**Memory stores sit under `/mnt/memory`, outside my `/workspace` directory. Do I have to whitelist each one by hand for the file tools in a self-hosted Claude Managed Agents sandbox?**

You don't, as long as you run the SDK's `EnvironmentWorker`. The `read`, `write`, `edit`, `glob` and `grep` tools are limited by two lists on `AgentToolContext`: `allowed_roots` names directories reachable beyond the working directory, and `read_only_roots` names paths that `write` and `edit` refuse. `EnvironmentWorker` adds the session's memory store directories to these lists itself.

Keep in mind what the lists cover. They restrict the file tools and nothing else, so `bash` is unaffected by either list, including for the memory directories. The host still needs Linux or macOS and a writable `/mnt/memory`.